The `description` field of a `ResourceLink`, a pointer to a resource the server can read, says what that resource represents. It is an optional string in the Model Context Protocol (MCP) schema version 2026-07-28. Clients can use it to improve the LLM's understanding of the available resources, so it works like a "hint" to the model.

```json
{
  "type": "resource_link",
  "uri": "file:///project/src/main.rs",
  "name": "main.rs",
  "description": "Primary application entry point"
}
```